The arrow keys in Claude Design do different things depending on where you are. With an artboard selected, which you do by pressing Space on its title, they move the artboard one pixel at a time, or 10 pixels with Shift held. Inside an artboard, the same keys take you to the next or previous layer. That holds with or without Shift, and the arrow keys there never move the layer itself. This is the same on Mac and Windows.